**Missing or duplicated self view in a Windows Zoom video app**

Two symptoms involve the local participant in apps built on the Zoom Video SDK for Windows. Your own video can be absent, which the Zoom plugin's `video-sdk/windows` skill (anthropics/knowledge-work-plugins) attributes to a subscription on the wrong user. Or your video can turn up among remote participants, which the skill attributes to not excluding yourself. For the second symptom, guard each remote subscription:

```cpp
if (user != myself)
```

For the first, fetch the correct user for self video with `session->getMyself()`.